An engineering manager, Wei, tracks his team's Claude Code usage and asks whether the gray next-step hints that appear after each reply are free.

They are not free. Claude Code generates each next-prompt suggestion with a short background request to the same model the session is using, and that request counts toward the plan's usage limits or API costs. Because it reuses the conversation's prompt cache, it consists mostly of cache reads plus a few output tokens. Claude Code skips a suggestion when the prompt cache is cold, to avoid unnecessary cost.

To turn suggestions off, Wei's developers can disable **Prompt suggestions** in `/config`, set `promptSuggestionEnabled` to `false` in the settings file, or set an environment variable that takes precedence over the setting:

```bash
export CLAUDE_CODE_ENABLE_PROMPT_SUGGESTION=false
```